The nested `evaluated_permission.type` inside an `auto` `evaluation` never disagrees with the top-level `evaluated_permission` of the same Claude Managed Agents tool-use event. Whenever the `auto` permission policy produced the outcome, the two values are equal: `allow` with `"allow"`, `ask` with `"ask"`, `deny` with `"deny"`. In this fragment both read `deny`:

```json
"evaluated_permission": "deny",
"evaluation": {
  "type": "auto",
  "evaluated_permission": { "type": "deny", "reason_code": "high_risk" }
}
```